# Five mistaken assumptions about upgrading to Claude API version 2026-10-21

**"My shell scripts are safe, because only the SDKs changed."** The `ant` CLI changed too. In version 2.0.0, the `ant models` commands no longer take `--beta`. The flag now belongs to a separate command group:

```bash
# Before
ant models list --beta "$BETA"

# After
ant beta:models list --beta "$BETA"
```

**"Text Completions is old but still in my SDK."** The legacy Text Completions API is removed from the TypeScript, Go, Java and Ruby SDKs and from the `ant` CLI. Newer models and features don't support it, and the Messages API is the replacement.

**"The tool runner still summarizes long conversations with its own request."** That describes client-side compaction, which the TypeScript and Ruby tool runners no longer have. Server-side compaction takes its place and produces the summary inside the Claude API, without the extra request from the client.

**"I can leave `compactionControl` in my TypeScript code for now."** The option is absent from the tool runner's parameters type, so TypeScript reports it as an unknown property. The module `@anthropic-ai/sdk/lib/tools/CompactionControl` is removed as well, so imports from it have to go.

**"My PHP code never names `betas`, so the Models change skips me."** Code that passes arguments by position can still be affected. Because `betas` was dropped from `$client->models->retrieve()` and `$client->models->list()`, the `workspaceID` and `requestOptions` arguments each move up one place in both methods.